**My delete call for an external key came back 403 and the body mentions `sandbox_egress_restricted`. Is that a real error for this endpoint, or is something mangling the response?**

It is a real one. `sandbox_egress_restricted` is among the error codes that the Claude API's Delete External Key endpoint (`DELETE /v1/organizations/external_keys/{external_key_id}`) can return, and it comes with HTTP status 403. You'll find it as the value of `error.details.error_code` in the response body. The endpoint's other specific code is `external_key_in_workspace_policy`, which uses HTTP status 400, and the general HTTP errors of the Claude API can occur on this endpoint too.